Amara maintains a test suite for a game studio. She installed a newer `test-runner` plugin from a teammate's marketplace, but the older `test-runner` from another marketplace is the one whose hooks still fire. The **Errors** tab in `/plugin` (on Claude Code v2.1.296 or later) confirms that the old copy holds the name and the new copy's hooks were left out.

Claude Code lets only one plugin per manifest name run its hooks, so she has to free the name. First she disables or uninstalls the older copy. Then she runs this in her session:

```
/reload-plugins
```

The reload registers the hooks of the remaining copy and clears the note from the **Errors** tab. These steps don't work when the copy holding the name is turned on by the organization's managed settings, because that copy can't be disabled.